Billing for Enterprise Frontier Safeguards (EFS, beta) on Claude Platform on AWS comes entirely from the cloud side, because Anthropic doesn't charge for EFS. The cloud provider bills for:

* storage
* reads and writes
* key operations
* any applicable network transfer

The last item can be affected by geography, as Anthropic reads from and writes to the bucket from its own regions.